**Same keyword, one call fails and one succeeds**

After installing v1.0 or later of the Anthropic Python SDK, a developer sees one structured outputs call raise `TypeError` while a neighboring call keeps running. The failing one passes its schema as a dictionary, `output_format={...}`, and the fix is to pass it through `output_config`. The working one hands a Pydantic model to `parse()` or `stream()` as `output_format=Model`, which the SDK converts to `output_config` on sending, with no beta header involved.